**Q: I'm testing whether my agent uses its search tool at the right moments. All my cases are ones where searching is needed. What am I missing?**

The cases where it shouldn't search. With only positive cases, a model that always searches scores perfectly. The eval-audit-and-sweep audit checklist, from Anthropic's "Picking the Right Model" workshop, names this check "both-directions coverage": an eval of a decision or behaviour needs both the positive and the negative case represented. An eval for "does the agent search when it should" also needs "does the agent *not* search when it shouldn't." In the checklist's words, "One-sided evals produce one-sided optimisation." The same check applies to refusals, tool use, escalation and similar two-sided behaviours.